**Where does the code start running?**

Camille, an embedded developer, wants her JavaScript to run each time Claude is about to use a tool in Claude Code. She has an empty file and doesn't know what the entry point should look like.

Her file is the hooks module of a mod, a Claude Code plugin whose code runs on events (v2.1.287 or later). When the mod loads, Claude Code calls the `register` function that the file exports and passes it a function named `on`. Each call to `on` registers an event handler, called a hook, for the event it names:

```javascript
let calls = 0

export function register(on) {
  on('tool.call', async ($, e, next) => {
    calls += 1
    return next(e)
  })
}
```

This hook handles `tool.call`, and `return next(e)` lets the tool run as usual. Further `on` calls add more hooks.